**Questions and answers on four Claude Marketplace service partners**

Accenture, 3Pillar Global, Accion Labs and A.Team are all listed on the service partners page of the Claude Marketplace on claude.com, where each firm carries a tier label.

**Which of the four is in a different tier from the others?**
Accenture is the Global Premier partner in the group. 3Pillar Global, Accion Labs and A.Team are each labeled Select.

**How does Accenture describe its business?**
It calls itself a global professional services leader and puts its workforce at 779,000. Strategy, consulting, technology and operations are the channels it names, and it says it uses them worldwide to help enterprises reinvent with AI, cloud and digital technologies.

**Who does 3Pillar Global work for, and what does it deliver?**
High-growth companies are its clients. They receive technology consulting and full-lifecycle software development, which yields intelligent software, data and AI, and cloud solutions. The firm operates at the intersection of product engineering and cognitive computing.

**What kind of company does Accion Labs say it is?**
Accion Labs uses the label AI-led Innovation Engineering. It helps enterprises at three stages with their software and digital platforms: building them, modernizing them and operating them. To do so, it draws on five areas together, namely AI, data, cloud, automation and digital engineering.

**What does A.Team build?**
A.Team builds what it terms intelligence systems. The company makes three claims for them: they embed into workflows the customer already has, they learn from the decisions the customer makes, and they get smarter with every business cycle.